**Q: What does Lattice actually output in the Strand AI connector for Claude?**

Lattice predicts spatially resolved protein-marker channels from routine H&E histology slides. Strand AI describes these outputs as virtual multiplex immunofluorescence: channels showing where several protein markers fall across the tissue, produced by a model's prediction instead of by physical staining. The input is an ordinary H&E slide, and the output is a set of predicted marker channels aligned to that tissue. Lattice is the first capability Strand AI has made available through its Claude connector. Its use is limited to research, and it is not for clinical or diagnostic procedures.